A volunteer maintains the newsletter drafting tool for a community garden, paying for its Claude API usage out of pocket. He has trimmed the output instructions and wants to know whether drafts arrive sooner, so he plans to replay every past newsletter overnight.

Each timed run is real Claude API usage and is billed. The recommended run is the cheapest one that can answer his question, with the expected cost stated and approved before it starts. It should time the old and new setups side by side on the same tasks from the same client, because latency varies with traffic load and time of day. If several runs are needed, one approved budget covers them all and nothing beyond it. He can also decline to spend anything. The latency work then continues on estimates, which size a change as largest, medium or small, since seconds come only from timing.